Priscilla, a communications writer, got an email saying Claude was now available in Office for her agency, with no hint of where to click. She searched Word's menus for a chat window and found none.

She should look at the ribbon. Once a Claude for Government deployment of Claude for Microsoft 365 reaches a user, a **Claude** button appears on the **Home** tab in Excel, Word, and PowerPoint. The add-in also shows up under **Admin Managed** in Office's add-ins window, where Office names it **Claude for Government**. Selecting the **Claude** button opens the Claude pane next to her document, and the pane displays a **Log in** button for signing in. Claude for Microsoft 365 is an Office add-in, in early access in Claude for Government, that lets Claude work beside the open file.